**Delta types of `content_block_delta`**

`content_block_delta` is the event that updates a content block in a Claude Messages API stream, and the `type` inside its `delta` object says what kind of update it is:

- `text_delta` carries text.
- `input_json_delta` carries the input of a `tool_use` block, the block in which Claude calls a tool.
- `thinking_delta` carries thinking.
- `signature_delta` is the last delta of a `thinking` block.

```json
{"type": "content_block_delta", "index": 0, "delta": {"type": "text_delta", "text": "Hello frien"}}
```